`session.status_idle` is the Claude Managed Agents event that reports an idle session, and it does not always end the turn. When `event.stop_reason.type` is `requires_action`, the session is waiting on the client, so the loop keeps streaming. Any other stop reason lets the loop exit. In TypeScript, a label allows `break loop` to leave the loop from inside the `switch`; `stream` comes from the beta `client.beta.sessions.events.stream`.

```typescript
loop: for await (const event of stream) {
  switch (event.type) {
    case "session.status_idle":
      if (event.stop_reason.type !== "requires_action") {
        break loop;
      }
      break;
  }
}
```